**An architect asks:** I'd like a single code path for the Claude Compliance API remote session list. Sort by `updated_at`, start from last year for the first load, then keep going incrementally. Workable?

**Answer:** You need two paths, because the two orders of `GET /v1/compliance/apps/sessions/remote` do different jobs.

`order_by=updated_at` is for polling sessions with new activity. It requires `updated_at.gte` or `updated_at.gt`, and the first-page bound must be within the last 30 days. A start date from last year returns a 400 `invalid_request_error`:

```text
With order_by=updated_at, updated_at.gte or updated_at.gt must be within the last 30 days. To read older sessions, use order_by=created_at.
```

Run the initial load in the default order, `order_by=created_at`. Then switch to `order_by=updated_at` with a recent bound for the incremental checks.